`ThinkingBlock` is one of the block types that a Claude API reply can hold in `$message->content` in the Anthropic PHP SDK, along with `TextBlock` and `ToolUseBlock`. With extended thinking enabled it can occupy the first slot of that polymorphic array. Reading `->text` on `content[0]` then throws, as it does whenever the first block is not a `TextBlock`. Test the type before reading:

```php
foreach ($message->content as $block) {
    if ($block->type === 'text') {
        echo $block->text;
    }
}
```